Counting machines gave a radio broadcaster's developer the wrong checklist. One MCP tunnel in Claude Enterprise serves the station's archive-search assistant: two Helm installs share a cluster, a Docker Compose install is stopped, and another Compose host was added to a first one.

Checking the tunnel's certificate authorities (CAs) after revoking a setup token goes by install. Print the CA fingerprint of every install of the tunnel, including the stopped one and both that share the cluster. On Helm, use each install's own name and cluster context. On Docker Compose, work from each install's own deployment directory.

Two things affect the tally. An added host uses its first host's CA, so it brings no CA of its own. A forward proxy's CA isn't expected among the fingerprints either. An Owner then compares the fingerprints with **Certificates** on the tunnel's page.